If a tool's own entry is silent on an option, the value comes from the settings for the whole toolset, and if those are silent as well, the system default applies. The Claude Messages API's beta MCP connector merges `enabled` and `defer_loading` this way for each tool of a Model Context Protocol (MCP) server. When two layers both set a field, the more specific one wins. In an `mcp_toolset`, the per-tool layer is named `configs`, the set-wide layer is named `default_config`, and the process is called configuration merging.